**Claude Desktop complains that our hardened server "allows too few SSH sessions per connection". Do we have to loosen the config?**

That's one of two options. The message `<host> allows too few SSH sessions per connection` comes with the code `[SESSION_LIMIT]` when Claude Desktop sets up an SSH remote session. The direct fix is to raise `MaxSessions` in the host's `sshd_config`, for example to 10, which is OpenSSH's default:

```text
MaxSessions 10
```

Reload the SSH server after you change the file.

If the host must keep its current limit, leave `sshd_config` as it is and use the device's OpenSSH client for the connection instead. The device is the computer that runs Claude Desktop.